A maintainer at a small agency installs the partner-built Zoom plugin from Anthropic's knowledge-work-plugins GitHub repository. She wants Claude's help building video calls that run in a browser, but she cannot find a slash command for that job.

The guidance lives in the plugin's video-sdk/web skill, which covers the Zoom Video SDK for Web, a JavaScript/TypeScript integration for browser-based video sessions. Its front matter sets `user-invocable: false`, so it is not a workflow she launches by name. It lists trigger phrases instead:

```yaml
name: video-sdk/web
user-invocable: false
triggers:
  - "video sdk web"
  - "custom video web"
  - "attachvideo"
  - "peer-video-state-change"
  - "web videosdk"
```

The skill gives Claude guidance on real-time video and audio, screen sharing, recording, and live transcription in the browser.